**A season of greenhouse sensor readings and one question**

"Which nights dropped below target temperature?" a grower asks a greenhouse monitoring app. The app answers by turning a very large table of sensor readings into text and placing it in the prompt to the Claude API, paying input tokens for every row.

On Claude Platform, the Files API paired with code execution replaces that inlining. The table is stored as a file and mounted in the code execution sandbox, Claude computes over it there, and only the answer enters the context.

The pairing suits this question because there is something to extract: a filter across many rows. When a task has nothing to extract or compute, skip it, since the sandbox round-trip only adds tokens. The comparison should also include sandbox container time, which bills hourly beyond a free allowance.